**The three cache escape hatches**

The escape hatches for tools, system instructions and `effort` preserve the Claude API prompt cache by carrying the change in a system message inside `messages[]`, after the cached prefix. Each has separate availability. The `effort` form requires the `mid-conversation-output-config-2026-07-01` beta header and works on Claude Fable 5.2 and 5.1, Claude Mythos 5.2 and 5.1, Claude Opus 5.6, 5.5 and 5, Claude Sonnet 5.6 and 5.5, and Claude Haiku 5.5 (thinking on only):

```json
{"role": "system", "content": [], "output_config": {"effort": ...}}
```